**Which computer use actions get an image back, and which get text?**

In Claude's `computer_toolset_20260801` toolset, two member tools need an image in their `tool_result`: `screenshot` and `zoom`. Send it as an `image` block, for example with a base64 PNG source:

```json
{
  "type": "tool_result",
  "tool_use_id": "toolu_01Xf5W1sD8Q9aBcJ7kLmN2pQ",
  "toolset_name": "computer",
  "content": [
    {
      "type": "image",
      "source": {
        "type": "base64",
        "media_type": "image/png",
        "data": "iVBORw0KGgo..."
      }
    }
  ]
}
```

The remaining members are satisfied by text. After `left_click` or `type`, a short acknowledgment such as `OK` is enough. Treat `cursor_position` separately: its result is also text, but the text is the coordinates. All of these results go back to the Messages API with `"toolset_name": "computer"` on them.